Priya, a backend engineer, has an approved design document for a new billing feature. Her habit is to open a terminal, paste in the description and tell her coding assistant to start building, and she keeps finding out halfway through that it understood something differently.

Claude Academy's AI-native SDLC (software development life cycle) playbook recommends a different opening move: make plan mode the default starting point for Claude Code sessions. In plan mode, Claude reads the codebase and produces a written plan without changing anything. Priya starts the session in plan mode and gives Claude the approved `spec.md`, the specification from Stage 2: Design. She lets Claude interview her about it, and she iterates on the plan until she is happy with it. Only then does she accept the plan and let Claude implement it.